**Q: I ran `gcloud auth application-default login`. Do I now need to hunt down the JSON file it wrote and paste its path into Claude Desktop on 3P? Provider is Claude Models on Google Cloud (Anthropic managed).**

No, leave the path out. In the in-app configuration window, set **Credential kind** to **Cloud vendor profile** and keep **GCP credentials file path** empty. An empty path is what tells Claude Desktop on 3P to use the Application Default Credentials that the gcloud command saved on that device. You only fill in that field when you distribute your own Google credentials file instead. With this method you also have to list at least one full model ID under **Models**, for example `claude-sonnet-5-5`.